Running code directly is an alternative to the virtual machine that Claude Science (beta) uses by default on a Mac or Windows PC through the Claude desktop app. It lets the code use software already installed on the computer. Three kinds of machine support it: an Apple silicon Mac, a Linux computer, and a Windows 11 PC. The trade-off is that your files are less protected than they are in the virtual machine. On Team and Enterprise plans, an admin must allow this option before it can be used.